**Should every error coming out of the Go session tool runner for Claude Managed Agents crash my program?**

All but one. You drive the runner, created by `client.Beta.Sessions.Events.NewToolRunner` in the Anthropic Go SDK, by ranging over `runner.All()`. An error counts as fatal only when it isn't `anthropic.ErrSessionTerminated`, which you test with `errors.Is`:

```go
defer runner.Close()
for _, err := range runner.All() {
    if err != nil && !errors.Is(err, anthropic.ErrSessionTerminated) {
        panic(err)
    }
}
```

This range loop is what drives the runner as it executes allowed custom tool calls and sends their results. It doesn't show the agent's messages or send confirmations, so your own event loop runs beside it in a goroutine. Use the latest SDK, since an older runner can run a denied call.